Titles are the one part of Claude's thinking feature that falls outside HIPAA eligibility. Thinking is the reasoning Claude does before it answers, and it is HIPAA eligible. Thinking titles, the option for showing a short status line while Claude thinks, are not. The exclusion is enforced on the request itself: when a HIPAA-enabled organization sends the `thinking-display-titles-2026-12-01` beta header, the API returns a 400 error.